A freelance developer is setting up sandboxes on a client's own servers so Claude sessions can run there. She has started sketching a script that would tell Anthropic, job by job, that her machine picked something up.

That script is unnecessary. The Claude API's SDKs and CLI provide a pre-built environment worker, the component that orchestrates sessions with self-hosted sandbox environments. It calls the beta environment work endpoints automatically, and Acknowledge Work (`POST /v1/environments/{environment_id}/work/{work_id}/ack`) is one of them. The endpoints are listed in the API reference for information, and developers do not need to invoke them directly. Her practical route is to run the provided worker and let it acknowledge each work item, which moves the item from `queued` to `starting` and takes it out of the queue.